**Briefing: workflows, signatures and onboarding in the Paperform plugin for Claude**

Three skills in the Paperform plugin for Claude go beyond building a form. They involve two other names from the plugin's marketplace listing: Stepper, used for workflows, and Papersign, used for documents sent for e-signature.

*Workflows.* The build-a-workflow skill builds a Stepper workflow that acts on a trigger, meaning the occurrence that sets the workflow off. The listing names four triggers: a new form submission, a schedule, a webhook or an app event. The skill tests the workflow's steps and publishes it after confirmation.

*Signatures.* The send-for-signature skill prepares a Papersign document from a template. It sends that document for e-signature only after explicit confirmation. Users would reach it with requests such as "send this for signature" or "get this contract signed".

*Onboarding.* The client-onboarding skill works across Paperform, Stepper and Papersign together to set up a client onboarding flow. The flow has three parts: an intake form, a workflow that records each new client in another app, and an agreement sent for signature.

*How they relate.* Of the three, build-a-workflow and send-for-signature each centre on one tool, while client-onboarding spans a form, a workflow and an agreement. The listing describes a confirmation step for both of the single-tool skills. For build-a-workflow, confirmation comes before publishing, and for send-for-signature, explicit confirmation comes before the document is sent.